**What is the market research helper in Anthropic's competitive-analysis example set up to do?**

The sample `market-researcher` subagent in Anthropic's "Skills explained" guide (March 5, 2026) has three tools: Read, Grep and Web-search. A subagent is a self-contained agent with its own context and tool permissions, and the guide marks this setup step as Claude Code/SDK only. The description says that it researches market trends, industry reports and competitive landscape data, and that it should be used proactively for competitive analysis. Its prompt lists four steps and a closing rule:

```
When researching:
1. Identify authoritative sources (Gartner, Forrester, industry reports)
2. Gather quantitative data (market share, growth rates, funding)
3. Analyze qualitative insights (analyst opinions, customer reviews)
4. Synthesize trends and patterns

Present findings with citations and confidence levels.
```